`recording.completed` is the Zoom webhook that the Zoom plugin's recording pipeline example names as an instance of a recording-related webhook. In that example, part of the plugin's rest-api skill in Anthropic's knowledge-work-plugins repository, subscribing to such webhooks is the first step of ingesting cloud recordings. A webhook is an event notification sent to the app, and its arrival sets off the second step: the app fetches the recording files through Zoom's recordings endpoints.